**Worked example: a slow workflow run over several hundred documents**

A developer uses Claude Managed Agents (beta, `managed-agents-2026-04-01`) with dynamic workflows, where the agent writes a workflow and a run executes it in phases. One run finished later than she wanted. Its events show a long quiet stretch before the final phase, and her first idea is to edit the agent's system prompt to shorten that phase.

She holds the edit. The timings tell her when phases and threads ran, but they leave out what the workflow made them wait for. To improve the speed of a past run, she should read that run's workflow before touching the agent or her client code.

She begins with the evidence already in the session. In `workflow_run.created` she reads the run's name and description and those of its phases, noting that one phase name looks truncated because the event keeps only 64 characters of a name. Next she goes through the run's threads, each a context-isolated event stream. On each thread's own stream, an `agent.thread_message_received` event shows the first input that the workflow supplied. For the agents that the workflow defined, she reads `system` on the thread's `agent` to see the prompt the workflow gave them.

She now knows how the documents were divided, but not why the last phase waited. Rerunning the job to watch more closely would not answer that, because another run would have a new workflow. With the work done and no run open, she asks the agent in the original session to print the workflow, and she plans her edit after reading it.